A developer at a marketing agency uploaded a package of brand-voice instructions for the agency's campaign tool, which calls the Claude API. It works there. Then a copywriter opens claude.ai, cannot find the package, and files a bug. A programmer reports the same gap in Claude Code.

Nothing is broken. The package is a custom Agent Skill, and custom Skills do not sync across surfaces, meaning the separate places where Claude is used. A Skill uploaded to the API is not available on claude.ai or in Claude Code. The reverse holds too: a Skill added on claude.ai or in Claude Code does not show up in the API.

Each surface requires separate uploads and management. To serve all three colleagues, the developer keeps the API upload, adds the Skill on claude.ai, adds it in Claude Code, and maintains each copy on its own surface.